**Briefing: the Desktop Commander plugin**

Desktop Commander is a plugin listed in the Claude plugin marketplace on claude.com, at https://claude.com/marketplace/plugins/desktop-commander. Its listing describes it in one sentence: "MCP server for terminal commands, process management, and file operations across text, code, PDF, DOCX, Excel, images, and structured data." MCP stands for Model Context Protocol.

**Three areas of work.** That description names three things the server is for:

1. Terminal commands
2. Process management
3. File operations

**Seven kinds of content.** File operations is the area that the description spells out in the most detail. According to the listing, Desktop Commander's file operations cover text, code, PDF, DOCX, Excel, images, and structured data. Three of the seven entries point to particular document or spreadsheet formats (PDF, DOCX and Excel). The other four are broader categories (text, code, images and structured data), and the one-sentence description does not break them down into individual file extensions.

**Other details on the listing.** The marketplace page for Desktop Commander has a "Plugin source" entry with a "View source" link. It also displays an install count, which stood at 7,023 when the page was captured.

**Whose claim this is.** The three areas and the seven kinds of content are the listing's own summary of the plugin. That summary names what Desktop Commander covers without describing the individual commands, process controls or file actions that it offers.